**Q: Hmm, possible bug? In the raw SSE stream from the Claude API, my `content_block_start` event has `"text":""`. Did I lose the first words?**

Nothing was lost. In the Claude API's raw Server-Sent Events (SSE) stream, a text block opens with empty text, and the words follow in `content_block_delta` events. The opening and closing events for a text block look like this:

```
event: content_block_start
data: {"type":"content_block_start","index":0,"content_block":{"type":"text","text":""}}

event: content_block_stop
data: {"type":"content_block_stop","index":0}
```

Both events carry the block's `index`, which is `0` here, and the delta events between them carry it too. The start event tells you the block's type through `content_block.type`. The stop event has only `type` and `index`, so use the index to match it to the block that it closes.